Debt validation letters, FDCPA demands and answers to collection suits are the examples offered for consumer practice when a supervising professor picks templates for `/draft`, the drafting command in Claude's plugin for law school clinics. Family practice has its own examples: a protective order petition, a custody motion and a financial disclosure. These two rows belong to the practice-area templates table in Part 5 of the legal-clinic plugin's `cold-start-interview` skill, found in the anthropics/claude-for-legal repository on GitHub.